**Two weather tools, and Claude keeps grabbing the historical one. Should I rename them?**

*I'm using tool use on the Claude API with `get_forecast` ("Returns weather data for a city") and `get_past_weather` ("Fetches weather records for a city"). Questions about tomorrow go to the second tool.*

Look at the descriptions first. When Claude calls one tool and you wanted another, ambiguous descriptions are the likely cause, and yours say nearly the same thing. Each one states WHAT the tool does, but neither states WHEN to use it. Sharpen both so that the situation separates them:

```text
get_forecast:     Use when the user asks about today or future dates.
get_past_weather: Use when the user asks about dates that have already passed.
```

Keep the explanation of what each tool does, and add the "when" alongside it.